Hannah coordinates events and has hundreds of free-text survey responses in a spreadsheet. She has been pasting them into a chat one after another, and she also wants to try her prompt on many sample responses before trusting it.

Claude for Sheets suits both jobs. A reference answer in the evaluation set of the Claude Cookbook's retrieval augmented generation guide, published July 2, 2024, names two benefits. First, it lets users test prompts across evaluation suites in parallel, which is faster than running chained prompts sequentially. An evaluation suite here is a collection of test inputs for a prompt. Second, Claude for Sheets is well suited to office tasks such as survey analysis and data processing.

For Hannah, that means using Claude for Sheets to check her prompt against a set of sample responses in parallel, then using it for the survey analysis itself.